**Q: Do I need a paid Claude plan for the "AI Fluency for small businesses" activities?**

No. The activities in this Claude Academy course can be completed without any paid subscription. You do need access to a language model, since you practice by working with one throughout the course, and getting started is free. To use Claude, Anthropic's AI assistant, visit claude.ai and create a free account. The course allows 5–10 minutes for its exercise on getting access. If you would prefer a different AI chatbot, the course permits that as well.